**Q: Which command connects my project to Vercel when I'm using the Vercel plugin for Claude Code?**

Use the setup command:

```
/vercel-setup
```

In the Vercel plugin for Claude Code, `/vercel-setup` does two jobs: it initializes the Vercel CLI, which is Vercel's command-line interface, and it links your project. It is one of three slash commands named in the plugin's listing in the Claude plugin marketplace. The other two are `/deploy`, which pushes the application to production, and `/vercel-logs`, which fetches and analyzes deployment logs. The same listing counts streamlined project setup with environment variable management among the plugin's key features.